**Why pack rejects a state machine in html-plan**

Two faults make the html-plan pack step refuse a lifecycle diagram: a state that cannot be reached, and a dead end lacking the word `final`. An ending state in the `doc-machine` block is therefore declared like this:

```
state cancelled final   # Back in Drafts.
```

The html-plan blocks reference adds guidance on size and marking for `doc-machine`. It advises staying within 8 states. States cannot carry `+` or `-`, since those marks apply solely to arrows. An arrow that depends on a decision gets `+`, and an entirely new machine gets no marks.